Cache hit multipliers in Claude prompt caching come in three tiers, each a fraction of the model's base input price charged when stored content is retrieved:

- 0.025x: Claude Fable 5.2, Mythos 5.2, Fable 5.1 and Mythos 5.1
- 0.05x: Claude Opus 5.6, Opus 5.5, Sonnet 5.6 and Sonnet 5.5
- 0.1x: all other models

The version matters more than the family name. Claude Fable 5, Claude Opus 5 and Claude Sonnet 5 all belong to the 0.1x tier.